The `run` command of `axt-verify` follows a fixed sequence against the beta Access Transparency transparency log:

1. Fetch the latest checkpoint and verify its signature and origin line.
2. Prove the log is an append-only extension of the checkpoint saved by the previous run.
3. Page through Access Transparency events on the Activity Feed.
4. Rebuild each event's leaves (its log entries), verify an inclusion proof against them, and compare events verified earlier with what was recorded then.
5. Save the new checkpoint and progress to the `--state` file, where the next run starts.